**An edit that saves without the Save changes button**

Two kinds of action save a change to a live Linked billing app whose organization is invoiced by Anthropic for API usage and buys no prepaid credits. One is clicking **Save changes** in the Claude Console. The other needs no such click and gives no chance to confirm, and neither a domain check nor a review follows it. In the Claude Platform OAuth beta, that second action is uploading or removing the app's logo.